Two effort levels on Claude Opus 5, `xhigh` and `max`, cannot be used with thinking switched off. Effort governs how much the model thinks, and a request at either of those levels that also disables thinking gets a 400 error from the Claude API. To resolve it, either drop effort to `high` or lower, or return to the default for Claude Opus 5, which is thinking enabled. The setting that causes the conflict at those two levels is `thinking: {"type": "disabled"}`.